A Claude sign-in button belongs on the product's login page and starts signing in with Claude (beta). For every click, the app sends the user to Claude, exchanges the returned code for an ID token, and then finds the existing account or creates a new one. The button can't be the only way in. Some people in Claude Enterprise organizations can't sign in with Claude, even if they signed up that way earlier, so every account needs another way to log in.